An alert rule at a solar-panel quoting service never fires. Its author typed the name of a traced Claude operation from memory, along with a property to match on, and now suspects that one of the two is misspelled.

In OpenTelemetry those traced operations are spans, and their properties are attributes. Claude Platform's span reference, at `https://platform.claude.com/docs/en/api/opentelemetry/spans.md`, is the place to look up a span's name, its parents, its children and its attributes. The author can pull it down as Markdown and search it:

```bash
curl https://platform.claude.com/docs/en/api/opentelemetry/spans.md
```

After confirming the span name, he should check that the attribute belongs to that span. The parent and child listings help if the rule turns out to be aimed at the wrong level of the trace.